The Messages API and Managed Agents, two Claude Platform products, attach Model Context Protocol (MCP) servers in different ways. With the Messages API, the beta MCP connector expects every request to pass `mcp_servers` along with a matching `mcp_toolset` in `tools`. Managed Agents instead has the developer declare MCP servers on the agent. Credentials then come from each session, which references a vault, so the agent definition contains no secrets.